A developer of a recipe-planning assistant wrote a tidy serializer that skips any content block with no text. While debugging on Claude Fable 5.1, he notices that saved conversations hold almost no reasoning blocks, and he assumed the blank ones were noise.

Those blocks matter. On the Claude API, a `thinking` block's text is empty by default, and its `signature` carries the reasoning. A serializer that skips blocks with empty `thinking` text is therefore filtering out thinking blocks without anyone intending it.

Claude Fable 5.1 has preserved thinking, where replayed blocks are checked against the conversation that produced them. The kept blocks must form a contiguous window of the original sequence. Dropping from the front, the back or both is fine, but a block removed from the middle fails the block after the gap. The serializer should keep `thinking` blocks with their `signature` even when the text is empty, and replay them verbatim.